REPL state persistence is the feature of the Claude API's code execution tool that keeps Python interpreter state, such as variable bindings, from one request to the next. Three conditions apply together: the tool version is `code_execution_20260120` or later, programmatic tool calling (sandbox code calling the request's other tools) is used, and the requests reuse the same container. Claude Haiku 4.5 is an exception. It accepts the newer tool types, but neither programmatic tool calling nor state persistence is available on it, so they behave like `code_execution_20250825`.